**Updated findings from the `ReportFindings` tool**

`ReportFindings` carries `/code-review` results in host applications that request the findings list, such as the desktop app. Its use can continue after the first report. When Claude fixes those reported findings later in the same session, it reports them again. Claude Code then labels every finding in the updated findings list with one of three outcomes: fixed, skipped, or no change needed.